The `k12-education` plugin, which carries the K-12 teacher skills from the anthropics/k12-teacher-skills repository, is installed in Claude Code with three commands run in order. The first clones the repository, the second adds the cloned folder as a plugin marketplace, and the third installs the plugin from it. Claude for Teachers account holders can skip this, since the skills are already installed for them.

```
git clone https://github.com/anthropics/k12-teacher-skills
claude plugin marketplace add ./k12-teacher-skills
claude plugin install k12-education@k12-teacher-skills
```